**Erasing what Claude carries between sessions in a channel**

To get rid of what Claude retains about a Slack channel from one session to the next, a Claude Enterprise organization can remove the channel with the beta Claude Tag API. The retained information is called the channel's memory, and removal deletes it irreversibly. The erasure has limits. Files on self-hosted runners can persist, so can workspace notes that Claude saved from the channel, and a channel shared across an Enterprise Grid can keep its memory.